Combinable tools are a best practice for designing agents on the Claude API: provide tools that Claude can put together in creative ways. An example is a social media video agent with four tools:

- `bash`: access to FFMPEG for video processing
- `generate_image`: create images from prompts
- `text_to_speech`: convert text to audio
- `post_media`: upload content to social platforms